Dolly, an education company serving UK teachers, built a custom AWS Step Functions workflow to manage multi-stage prompting with Claude. Multi-stage prompting here means that a complex task is broken into focused steps, each handled by a separate Claude prompt. Amazon Bedrock provides model inference in this architecture. According to Dolly CTO Owen Morgan, the approach improves output quality and makes the system easier to maintain.